**Plain-language questions about actuals, budgets and forecasts**

Asking Claude a plain-language question about a company's actuals, budgets, forecasts or business metrics, and receiving an answer drawn from the company's live finance tables, is the use described for one plugin on Claude's marketplace. That plugin is the Datarails FinanceOS connector. The claim that answers are grounded in live tables comes from the connector's own listing, which presents it as a link between Claude and the company's consolidated financial data.